**I assumed any valid CIDR block works on a Claude IP allowlist, but my `/4` was rejected. Why?**

It's too wide. Through the Admin API's IP allowlist endpoints (beta), the broadest range you can add is `/8` for IPv4 and `/32` for IPv6. Anything broader returns 400 `ip_allowlist_range_too_broad`, and `ip_range` in `error.details` identifies the range to split into narrower ones.

Splitting uses up entries, so watch the second cap: a write that would grow the list past 1,000 ranges returns 400 `ip_allowlist_too_many_ranges`, which you fix by removing or combining ranges.

A range or list that's already over these limits is allowed to stay. Be careful about removing such a range, because you can't add it back.